**I'd like to carry on with a Cowork task in Claude Code without explaining everything again. Is there a way to bring it over?**

There is. To move a Claude Cowork task to Claude Code, follow three steps:

1. Open the task and select "Download task data."
2. Unzip the download and open the folder in Claude Code.
3. Run this command to pick up with your context:

```
/port-task-data
```

Claude Code in the desktop app runs on your computer and keeps your folders and history there. If you want a copy of everything instead of a single task, select "Export your Cowork data" on the card on the desktop home.